Two environment variables must be exported before Agent Battle setup can go ahead: a unique name chosen by the participant, held in `PARTICIPANT`, and the Minecraft license acceptance, held in `MINECRAFT_EULA`. A third, `ANTHROPIC_API_KEY`, holds the participant's own key from console.anthropic.com, but it can be skipped if SDK OAuth or workload-identity authentication is already available in the environment. Checking the two required variables, and stopping when either is missing, is the first step that the `/cwc-setup` Claude Code command in anthropics/cwc-workshops assigns to Claude.